An interface analyst at a hospital is mapping outpatient visits into a test system. Out of habit he wraps the visit type in a `coding` array, as he did for diagnoses, and then wonders whether that is right.

For the FHIR R4 Encounter resource it is not. The resource examples reference in the `fhir-developer` skill, part of Anthropic's experimental Claude for Healthcare plugin, notes that Encounter's `class` uses a Coding directly, not a CodeableConcept. The `system`, `code` and `display` sit in one object with no surrounding `coding` array. The same reference says Encounter requires `status` and `class`, while `subject` and `period` are optional (0..1).

```json
{
  "resourceType": "Encounter",
  "status": "in-progress",
  "class": {"system": "http://terminology.hl7.org/CodeSystem/v3-ActCode", "code": "AMB", "display": "ambulatory"},
  "subject": {"reference": "Patient/123"},
  "period": {"start": "2024-01-15T09:00:00Z"}
}
```